**Defining Claude Code plugin commands by file or inline**

A one-line command in a Claude Code plugin doesn't need a file of its own, because its text can be written straight into the plugin manifest, `plugin.json`, as `content`. A command kept in a file is referenced by path through `source`. The two styles can be mixed in a single object that maps each command name to its definition, and that object is the value of the `commands` key:

```json
{
  "name": "deploy-tools",
  "commands": {
    "about": {
      "content": "Explain what the deploy-tools plugin provides.",
      "description": "Describe this plugin"
    },
    "status": {
      "source": "./commands/status.md",
      "description": "Show the current deployment status"
    }
  }
}
```